**Q: If my `SessionStore.append()` call fails once, is that batch lost right away?**

Not on version 0.2.119 or later of the Claude Agent SDK for TypeScript. A `SessionStore` backs the `sessionStore` option, introduced as alpha in 0.2.113, which mirrors session transcripts to external storage. Version 0.2.119 made `SessionStore.append()` failures retry up to 3 times with a short backoff.

If the retries also fail, the batch is dropped and the SDK emits a `mirror_error` message. Seeing `mirror_error` therefore means the retries were used up and that batch did not reach your store. Watch for that message if your application needs to know about gaps in the mirrored transcript.